**Q: I administer Claude Desktop on 3P. Can I let people import from our company's claude.ai organization only, and what else changes if I do?**

Yes. List the permitted claude.ai organizations in `allowedOrganizationUuids` under `claudeAiImport` in the managed configuration for Claude Desktop on third-party (3P). Users can then import only by signing in to claude.ai, and only from a listed organization. A sign-in to any other organization or to a personal account is refused.

The setting also turns off two options in the import wizard: importing from a downloaded file, and importing earlier sessions on the computer. It doesn't affect the separate automatic import of sessions from an earlier third-party configuration. The wizard itself still needs `enabled` set to `true` under `claudeAiImport`, since it is off by default.